# Questions and Answers: Gaps and Conflicts in Cash Flow Snapshot Data

These answers cover the cash-flow-snapshot skill from Anthropic's Small Business plugin, found in the anthropics/knowledge-work-plugins GitHub repository.

**What does the skill deliver?**
It returns a 30/60/90-day cash flow forecast with percentage-variance confidence bands and named risk flags. A concise chat summary is one output, and the other is a downloadable XLSX workbook made with the xlsx skill.

**What if both QuickBooks and Xero are connected?**
MYOB, NetSuite, QuickBooks, Xero and Zoho Books are all treated as peers. When two are connected, the skill has Claude ask which one is the source of record, and totals come from that one only.

**Can Claude estimate the bank balance when it is missing?**
No. Assuming a starting balance is forbidden, because whether payroll can be met depends on the balance rather than the net. Claude pulls it or asks what is in the business account and as of what date. Should nobody know, the heading reads "no opening balance — net change only" and the risk flags leave out cash-on-hand.

**How is a customer with little history modeled?**
Below 3 recorded payments, the population mean becomes the point estimate, with a default ±30% variance band. CSV data with 3 or more payments per source gets a band from its actual payment variance instead.

**How wide can a band get?**
The low and high estimates come from this formula:

```
band_pct = weighted_avg_stddev_days / avg_payment_lag_days
low  = net_cash × (1 − band_pct)
high = net_cash × (1 + band_pct)
```

Here `net_cash` is inflows minus outflows. The value of band_pct is rounded to one decimal place and cannot exceed ±50%. Variance beyond that indicates data too thin to model, so it is flagged instead.